`EnvironmentWorker` is the Python SDK's worker for self-hosted Claude Managed Agents (beta). It takes an async client, an environment ID, an environment key and a working directory that already exists. The same key authenticates the client through `auth_token`.

```python
import os
from anthropic import AsyncAnthropic
from anthropic.lib.environments import EnvironmentWorker

environment_key = os.environ["ANTHROPIC_ENVIRONMENT_KEY"]
environment_id = os.environ["ANTHROPIC_ENVIRONMENT_ID"]
client = AsyncAnthropic(auth_token=environment_key)
worker = EnvironmentWorker(
    client,
    environment_id=environment_id,
    environment_key=environment_key,
    workdir="/workspace",
)
```

Running `worker.run()` as an asyncio task makes it an always-on worker, one that polls the queue continuously.